Why would adding one Agent Skill to a Claude Messages API request turn a prompt caching hit into a miss? Going from `[xlsx]` to `[xlsx, pptx]` changes the cacheable prefix, because Skills are rendered into the system prompt in a fixed order. A quieter cause affects custom Skills set to `"latest"`: a newly published version with a different description can invalidate the prefix. The remedies are pinned custom versions and an unchanging `skills` list in `container`, with the same entries in the same order.